**Questions Java developers ask about Managed Agents vaults**

*My agent definition names an MCP server by `name` and `url`. Where does the token go?*

It does not go on the agent. In Claude Managed Agents, an agent declares an MCP (Model Context Protocol) server without auth. The credentials for that server's URL are kept in a vault, and each session that needs them calls `.addVaultId(vault.id())` on `SessionCreateParams`.

*The token was refreshed. How do I get the new one into the vault?*

Rotate the existing credential with `update`, available under `client.beta()` in the Java SDK. Watch the argument order: the credential's ID comes first, and the vault's ID is supplied inside the builder. That differs from `credentials().create`, whose first argument is the vault ID.

```java
client.beta().vaults().credentials().update(credential.id(),
    CredentialUpdateParams.builder()
        .vaultId(vault.id())
        .auth(BetaManagedAgentsMcpOAuthUpdateParams.builder()
            .accessToken("xoxp-new-...")
            .expiresAt(OffsetDateTime.parse("2026-05-15T00:00:00Z"))
            .refresh(BetaManagedAgentsMcpOAuthRefreshUpdateParams.builder()
                .refreshToken("xoxe-1-new-...")
                .build())
            .build())
        .build());
```

*What type does the expiry field expect?*

For an MCP OAuth credential, `expiresAt` takes a `java.time.OffsetDateTime`. A timestamp held as text is converted first, for instance with `OffsetDateTime.parse("2026-04-15T00:00:00Z")`. The same type is used when the credential is first created and when it is rotated.

*How do I archive a vault?*

Pass its ID to `archive` on the vaults service. The call is a single line and needs no params builder:

```java
client.beta().vaults().archive(vault.id());
```